An organization's claude.ai marketplaces are exempt from `allowManagedPermissionRulesOnly` for the `allowed-tools` field that plugin skills and commands use to pre-approve tools, in Claude Code v2.1.284 or later. The group covers a marketplace the organization added and a default marketplace that claude.ai hosts itself. The exemption holds when the developer is signed in to that organization, whether or not an `extraKnownMarketplaces` entry exists. A marketplace made of a member's own uploads is left out.